Hana builds a timeline view for her team's agent runs. She times shell commands with her own stopwatch code, and she can link to output files only for helper agents that ran in the background.

Both gaps are covered by the `task_notification` message in the Claude Agent SDK for TypeScript. Version 0.3.331 changed `task_notification.output_file` to name a foreground subagent's output file, as it already did for background subagents. Version 0.3.334 added `duration_ms` for shell commands, which says how long the command ran.

On 0.3.334 or later, Hana drops her stopwatch code and reads `duration_ms` from the notification of each shell command. She links to `output_file` for foreground and background subagents alike.